More sessions go to a student's weakest subjects, and the strongest ones rank last, receiving review without heavy drilling, in plans made by the claude-for-legal Law Student plugin from Anthropic. The subjects being ranked come from the class syllabus when the plan is for a course, or from the NCBE subject outline matching the bar exam format (NextGen, traditional UBE or state-specific) when it is for the bar. The student can add or remove subjects on confirmation. The `study-plan` skill sets out these rules.